Some PDF forms have no fillable fields to set, so the answers have to be added as text annotations. Anthropic's instructions for Claude give an order of preference for finding the coordinates: extraction from the PDF's structure comes first because it is more accurate, and estimating visually follows only if that becomes necessary. This guidance sits under the "Non-fillable fields" heading of FORMS.md in the pdf skill of the anthropics/skills GitHub repository.